`GetMeetingRecordingController()` is a method of `IMeetingService` in the Zoom Meeting SDK for Windows. It returns an `IMeetingRecordingController`, the interface that handles local recording. The local recording example in the partner-built Zoom plugin (anthropics/knowledge-work-plugins) stores the result in a global pointer named `g_recordController` and checks it before going further:

```cpp
g_recordController = meetingService->GetMeetingRecordingController();
if (!g_recordController) {
    std::cerr << "Failed to get recording controller" << std::endl;
    return;
}
```